A litigation chart's type can be read from the start of its filename. Civil charts follow `element-chart-[count-slug]-[side]-YYYY-MM-DD`, and reviews follow `chart-review-[subject]-YYYY-MM-DD`. For patents, an infringement chart uses `claim-chart-infringement-[patent#]-claim[#]-[target]-YYYY-MM-DD`, while an invalidity chart uses `claim-chart-invalidity-[patent#]-claim[#]-[ref]-YYYY-MM-DD`. Every pattern ends in a date and takes the md, csv and xlsx extensions. The convention comes from `/claim-chart`, a skill in the litigation-legal plugin of Anthropic's claude-for-legal GitHub repository.